With no project tracker, calendar or chat tool connected, a product manager can still get sprint goals with success criteria, a capacity estimate that allows for paid time off (PTO) and meetings, a scoped and prioritized backlog, a list of dependencies and risks, and a finished sprint plan document. These five capabilities make up the standalone mode, which always works, of the `/sprint-planning` skill in Anthropic's product-management plugin from the anthropics/knowledge-work-plugins repository.